**Claude Opus 5.6, Sonnet 5.6, Fable 5.2, Mythos 5.2: advisor edits**

Claude Opus 5.6, Claude Sonnet 5.6, Claude Fable 5.2 and Claude Mythos 5.2 enforce the Claude API's history-editing check for every account. With these models, a mid-conversation edit to the beta advisor tool invalidates the thinking blocks already in the history, and the request returns a 400. Removing the tool counts as such an edit, as does changing its `model` or its `caching`. One exception exists, under beta `thinking-binding-controls-2026-08-01`: `thinking.block_binding.prefix_mismatch_behavior` is set to `"drop_block"` on the request that makes the edit and on every request after it.